`/init` is a command of Abo Fles, the Claude marketplace plugin that picks a Claude model and effort for every subagent. As the listing describes it, the command adds an Abo Fles override block to the project's CLAUDE.md file. That block comes with tier suggestions, which are based on what the project's code does.

```
/init
```